A developer who wants to leave an agent running and hear back on completion can do so in Claude Managed Agents after first defining an outcome, meaning a rubric that describes a good output. The agent then runs, and a notification arrives when it is done. Anthropic delivers that notification through webhooks, one of four features it introduced at Code w/ Claude SF 2026.